A furniture configurator test has Claude pick fabrics and colors on a retailer's site. The developer wants Claude to see the updated sofa right after each click and considers inventing a custom result format that bundles a status with a picture.

The browser use tool (`browser_toolset_20260801`) already allows the picture, and it has no room for a custom format. A member tool's `tool_result` may contain only `text`, `image`, and `browser_state` content blocks, the last of which reports details such as tab titles and URLs.

For a `left_click`, return the usual `text` acknowledgment and add an `image` block holding a screenshot taken after the action. Claude then receives the outcome without a separate `screenshot` call. The exception is tab management: results of `new_tab`, `list_tabs`, `switch_tab`, and `close_tab` are exactly one `browser_state` block and can't carry an image.